Six Instagram jobs each have a named skill in one Claude marketplace plugin. Captions go to instagram-caption, carousels to carousel-post, and weekly planning to content-calendar. Answering comments belongs to comment-replies, writing direct messages to dm-writing, and reviewing running keyword funnels to funnel-review. All six appear among the skills shown in the listing for the Saypage plugin.